Significant speed improvements become available when independent tasks are handed to several agents simultaneously and their results are then merged or processed concurrently. Work that calls for diverse perspectives or specializations is where this arrangement excels, according to Anthropic's "Building Effective AI Agents" guide. The guide's term for distributing tasks among concurrently running agents in this way is a parallel workflow.